**Porting a Python prototype to PHP. What's the argument for handing MCP credentials to a session, and is it spelled the same?**

The argument is a list of vault IDs supplied at session creation, and its spelling changes by SDK. In Claude Managed Agents (beta), a vault is a preregistered collection of credentials that authenticates the session to the agent's MCP (Model Context Protocol) servers. Your Python version looks like this:

```python
session = client.beta.sessions.create(
    agent=agent.id,
    environment_id=environment.id,
    vault_ids=[vault.id],
)
```

In PHP, `vault_ids` becomes `vaultIDs`. Watch the capitals if teammates use other languages: Java has `vaultIds`, C# has `VaultIds`, and Go has `VaultIDs`. The vault needs a credential whose URL matches the server declared on the agent, or the connection is attempted unauthenticated.